**Review comments on a developer's Claude Code setup notes (individual Max plan)**

The notes under review read:

```
1. export ANTHROPIC_API_KEY=...   # so Claude Code can log in
2. Buy a separate subscription for Claude Code
3. Do long jobs in PyCharm to save terminal usage
4. Account option missing? Run claude update and retry
```

**Line 1: remove it.** With `ANTHROPIC_API_KEY` set, Claude Code authenticates with that API key in place of a Pro, Max, Ultra, Team, or Enterprise subscription. The result is API usage charges instead of the usage included in the plan. Logging in with your Claude credentials is what connects the plan.

**Line 2: not needed.** One Pro, Max, or Ultra subscription covers both products. Claude on the web, desktop, and mobile apps handles writing, research, and analysis. Claude Code brings Claude models into the terminal or a supported IDE, where you delegate complex coding tasks while keeping transparency and control.

**Line 3: the reasoning is wrong.** PyCharm is covered by the plan, as are other JetBrains IDEs like IntelliJ, along with VS Code, Cursor, and other VS Code forks. You sign in with the same Claude credentials as in the terminal. IDE usage, however, counts toward the same limits shared across Claude and Claude Code, so moving work into PyCharm saves nothing.

**Line 4: incomplete.** When the preferred account isn't offered for authentication, the update is one of four steps. First use `/logout` to log out of the active session completely, then run `claude update`, restart the terminal completely, and finally run `claude` and pick the correct account.